**Q: My Claude agent does a few quick lookups per task. Would subagents, compaction or programmatic tool calling speed it up?**

For an agent shaped like that, the Claude Cookbook's latency optimization guide (November 2, 2026) dropped all three. Background compaction, which compacts the conversation so that no turn waits on it, had nothing to do, because each task was one short conversation that stayed below a compaction threshold. Subagents take on independent pieces of work, but the example agent's tasks were a few lookups in a row. Programmatic tool calling was ruled out because tasks took few calls and returned small results. These were verdicts about that agent's workload, so compare your conversation length, task structure and tool result sizes before reusing them.